The region where a Managed Agents agent runs model inference is decided at one of two levels. An agent with no region of its own uses the workspace's `default_inference_geo`, since its requests fall through to that value. An agent that does specify a region carries it as a string in `model.inference_geo`, an optional field. It shows up on the agent returned by the Claude API's beta Create Agent call, `POST /v1/agents` with `anthropic-beta: managed-agents-2026-04-01`.